# Briefing: The Staged Rollout of Redesigned Claude Code Projects

**Date of announcement:** September 17, 2026

**Status at announcement:** Beta

**What was released.** Anthropic made Claude Code's redesigned projects available in beta. In these projects a user describes a job and Claude manages it. The changelog entry was filed under the Projects feature, the Engineering department and the Individual account type.

**Who had it first.** The beta opened to select Claude Code users on the Pro and Max plans. Anthropic said more users would join over the following week, so holding a Pro or Max plan did not by itself guarantee access on the first day.

**The order of the rollout.** Anthropic described the new version of projects as arriving in stages:

- First: Claude Code.
- To follow: chat, Cowork, Team, and Enterprise.

The September 17 announcement named those later destinations without giving dates for them.

**What happened to existing projects.** Projects that Pro and Max users had already created were left unchanged for the time being. Anthropic said they would be upgraded later. It also offered a waitlist for earlier access.

**Sequence in brief.** Select Pro and Max Claude Code users received the beta on September 17, 2026; additional users were due during the week after; chat, Cowork, Team, and Enterprise were to follow Claude Code; and existing Pro and Max projects were set for a later upgrade.